No old pod should remain before you move on from the restart stage of replacing a self-supplied certificate authority (CA) for a Claude Enterprise MCP tunnel on Helm. Once the `openssl verify` check of the stored certificate prints `OK` in a cluster, restart that cluster's deployment and let the rollout finish:

```bash
kubectl -n mcp-tunnel rollout restart deployment/mcp-tunnel
```

Look for leftover pods by listing those labeled `app.kubernetes.io/component=gateway`:

```bash
kubectl -n mcp-tunnel get pods -l app.kubernetes.io/component=gateway
```